A controller hesitates to let anyone add quarters to the company's revenue model. His worry is breakage: lost links between sheets, overwritten notes, input colors that no longer mean anything.

Claude Academy's use case "Understand and extend an inherited spreadsheet" shows how Claude handled such a job. Given a four-tab SaaS revenue model, Claude added Q1 2026 through Q3 2026 in columns J through L on every tab. It kept all 348 original formulas and cross-sheet references, the Legend tab, the existing cell comments, and the color coding conventions.

To try it, he enables file creation in settings, uploads the model, and asks Claude to extend it following the original patterns. Afterward he can test the result as the example suggests: change one assumption and watch it cascade through the tabs.